**Q: A teammate told me that with the Zoom Video SDK for Web, the 1080p tier is for one-on-one calls and group sessions get less. Is that right?**

Your teammate has it right. The Video SDK Web reference in the partner-built Zoom plugin (anthropics/knowledge-work-plugins) lists resolution tiers by session size:

- 1:1 calls go up to 1080p.
- Small groups go up to 720p.
- Larger sessions are adaptive.

The figures for 1:1 calls and small groups are ceilings, stated as "up to", so a call between two people is not guaranteed 1080p. To see what the media stream can reach after joining, call `stream.getVideoMaxQuality()`, which returns a `VideoQuality` enum value from 0 (90P) to 4 (1080P).